Running a whole Claude workload at `high` effort pays the higher rate even for tasks that would pass at a lower setting. An alternative starts lower and sends only the failed tasks through again with effort raised. In Anthropic's tests this matched or slightly beat the pass rate of `high` everywhere while costing about 40% less, and the added delay was one more attempt for tasks that fail. The approach is called re-running failures at higher effort.